**I thought an MCP tool's input schema could only have `type`, `properties` and `required`. So `oneOf` is off the table, right?**

That was the restriction before SEP-2106, the Model Context Protocol (MCP) proposal created on 2026-01-06. In its TypeScript SDK reference implementation, `inputSchema` (the JSON Schema describing a tool's arguments) allows any additional JSON Schema properties, including compositions such as `oneOf` and `anyOf`. The root still has `type: "object"`, because tool arguments are objects.

Clients written before SEP-2106 may fail to validate an `inputSchema` with keywords beyond `type`, `properties` and `required`. Pathological combinations of composition keywords can also be expensive to validate, so implementations should set bounds such as a maximum schema depth. SEP-2106 is Final and kept as a historical record; the current MCP specification is authoritative.